**Is an accepted risk tied to the control or to the wording of its value?**

*I believed that accepting a risk on a Security posture control covered that control until we withdrew it. Directory sync comes back from the Compliance API like this, and I assumed it would stay put:*

```json
"id": "directory_sync_enabled",
"status": "failed_check_accepted_risk",
"rating": "passed",
"current_value": "Off"
```

The wording of the current value matters. If Anthropic rewords a control's current value, an accepted risk on that value is not in effect, even when your admins left the setting alone.

This affects counts. The `passed` rating includes every control with an accepted risk in effect, marked by `failed_check_accepted_risk` or `attested_accepted_risk`. Read `status` and `current_value` from each new response instead of carrying an earlier accepted risk forward in your own records.